**We rolled out Cowork recently and my manager keeps asking how many people have picked it up. Can the API tell me?**

It can, for organizations on a Claude Enterprise plan with an API key that has the `read:analytics` scope. Call the Claude API's Get Activity Summaries endpoint, `GET /v1/organizations/analytics/summaries`, and each day's entry will include three Cowork figures.

`cowork_daily_active_user_count` is the number of users with Cowork activity on that day. `cowork_weekly_active_user_count` widens the view to a rolling 7-day window, and `cowork_monthly_active_user_count` uses a rolling 30-day window. Set `starting_date` to your rollout date, as long as it is 2026-01-01 or later, and you get one entry per day to chart, over a range of up to 366 days.